Lucía leads staff training at an insurance company. She is designing one report template with a dropdown for slicing the data, and she hopes the same dropdown will work both for the add-ons employees install in Claude and for the skills they use.

It will, because the Claude organization Analytics API offers the same three dimensions for both. `AnalyticsPluginGroupBy` is the dimension for grouping plugin activity, and `AnalyticsSkillGroupBy` is the dimension for grouping skill activity:

```
AnalyticsPluginGroupBy = "product" or "rbac_group_id" or "user_id"
AnalyticsSkillGroupBy = "product" or "rbac_group_id" or "user_id"
```

Lucía's dropdown needs three choices. She picks `"product"` to compare Claude products, `"rbac_group_id"` to compare groups, and `"user_id"` to look at individual people, whether the report is about plugins or about skills.